**Does Claude always ask before reading my VS Code terminal history or checking my tabs?**

No, it depends on the mode you have the Claude VS Code extension in. A lookup is Claude checking your recent integrated-terminal commands and their output, or which files you have open in tabs. In Auto, Plan, or Bypass permissions mode, Claude might not ask before a lookup, and Auto is the default. In Manual or Accept edits mode, Claude asks first. If you haven't changed the mode, a lookup can therefore happen without a prompt. Anthropic described this behavior in its December 13, 2026 Claude changelog entry, "Ask about your VS Code terminal."